A chess-coaching site calls Claude through Azure. Its backlog holds three ideas: have another model step in automatically, let players log in using Claude, and register user profiles with the platform.

Claude in Microsoft Foundry supports none of the matching features, under either hosting option, but each one has a stated alternative:

- **Server-side fallback**, controlled by the `fallbacks` parameter, is unavailable. Use the client-side fallback pattern in its place.
- **Signing in with Claude** is unavailable. Create the app in an organization on the first-party Claude API.
- **User profile endpoints** (`/v1/user_profiles`) are unavailable. Create the profiles on the Claude API.

For planning, this means that the first idea becomes work in the site's own client code, while the other two are set up on the Claude API rather than at the Foundry endpoint.